CLAUDE.md, the markdown file that gives Claude Code persistent instructions for a project, a user or an organization, has a recommended size: aim for under 200 lines per file. Two costs come with going longer. The file takes up more of the context window, and Claude adheres less well to the instructions in it. The 200-line figure applies to each CLAUDE.md file and is a target to write toward.